`items.scope` is a read-only attribute on each row of `anthropic_beta_effective_spend_limits`, the data source in the public beta Anthropic Terraform provider that reports organization members' effective spend limits. It has seven nested attributes: `organization`, `organization_service`, `rbac_group`, `seat_tier`, `usage_tier`, `user` and `workspace`.

```hcl
data "anthropic_beta_effective_spend_limits" "all" {}

output "scopes" {
  value = [for row in data.anthropic_beta_effective_spend_limits.all.items : row.scope]
}
```